**SEP-3392's misparsing warning and the duty to validate**

SEP-3392 (Extension Lifecycle, created 2026-09-25) allows Experimental and Beta extensions of the Model Context Protocol (MCP) to make breaking changes under one identifier, and it warns about the consequence. Two implementations built against different revisions can negotiate the extension and then misparse each other's data. Implementations MUST therefore validate extension data, a requirement that comes from SEP-2133, the earlier proposal on MCP extensions.